**Questions and answers: regulatory scoping in the ai-governance-legal cold-start interview**

*Does the plugin begin with a fixed list of laws?*
No. The cold-start-interview skill, which sets up the ai-governance-legal plugin in Anthropic's claude-for-legal repository, forbids Claude to assume that any regulation applies. Claude asks the user which regimes they believe apply. It then researches AI-specific regulations that are in effect or pending wherever the company operates, deploys AI or has affected parties. The skill adds: "This landscape changes quickly — verify currency."

*What ground does the interview cover?*
There are five prompts. Jurisdictional footprint locates customers, employees, data subjects and business operations, and asks whether AI touches people there. Cross-border AI regimes come up if the company has users, customers or employees outside its home jurisdiction, and Claude researches whether those regimes reach the company's activity. The other three are US state AI laws, sector regulation and contractual requirements.

*How do contracts enter a regulatory footprint?*
Claude asks whether enterprise customers require AI disclosures, impact assessments or AI-specific terms in a DPA (data processing agreement). It also calibrates by asking where the team sits between full compliance mode for one or more AI-specific regimes and a primary focus on contract commitments from enterprise customers.

*Does it ask about existing dealings with regulators?*
Yes, under "Open regulatory matters." The first question is "Any regulator who knows you by name?", which covers investigations, voluntary commitments and consent orders relating to AI. The second concerns pending procurement requirements, and the skill's example is government contracts requiring AI certifications.